**I'm writing a typed request builder for signing in with Claude. Among the sign-in-specific authorization parameters, which are mandatory and which are optional or conditional?**

Three parameters have their own rules for signing in with Claude (beta), and each falls in a different category:

- **`scope` is required.** It holds one or more sign-in scopes, for example `openid email`. An ID token comes back only if `openid` is among them.
- **`nonce` is recommended.** Generate a random value of 512 characters at most. `auth.claude.com` returns it inside the ID token, and an app that sent one must check it.
- **`request_uri` is conditional.** Send it only after a pushed authorization request (PAR), set to the value that the PAR endpoint returned.